**From research to practice to review in one tool**

Studying the opposing case, sparring against it and then looking back at the results can all happen inside a single interactive tool. In Claude Academy's example on debate practice, Claude builds such a tool and labels those stages the Research Phase, the Practice Interface and the Analysis Phase. It is delivered as a React artifact named the Debate Practice Simulator.